**What did "The expanding toolkit" at Code w/ Claude 2026 cover?**

Its description promised three things. First, the session would walk through capabilities that had moved into the model, among them reliable tool use, context management, writing and running code, and computer use. Second, it would show what changed between model generations. Third, it would demonstrate how those capabilities combine, or in the description's words, "how they compose into agents that finish work instead of just starting it." A recording of "The expanding toolkit" is available on claude.com.